Two questions follow any upload to the Claude Files API: how will a message point at this file, and does the file expire? One object answers both in C#. The identifier for messages is read from `ID`, and the expiry is read from `ExpiresAt`, where `null` means that no expiry applies. Both properties belong to `FileMetadata`, which `client.Files.Upload` returns in Anthropic C# SDK 12.41.0 or later with no beta header.

```csharp
FileMetadata uploaded = await client.Files.Upload(new FileUploadParams
{
    File = File.OpenRead("slides.pdf"),
    ExpiresInSeconds = 7200,
});
var source = new FileDocumentSource { FileID = uploaded.ID };
Console.WriteLine($"{uploaded.ID} {uploaded.ExpiresAt}");
```